A freight forwarder labeled its agent's operations by port, and the Antwerp berth lookup became `ant__berth_status`. Tracking sessions that are already open keep working. Opening a new one is refused with a 400 error, and an edit to the agent isn't accepted either.

All three symptoms share a cause. In Claude Managed Agents (beta, header `managed-agents-2026-04-01`), a custom tool is an operation that your application runs, and new ones can't be named with the `ant__` prefix. An existing tool might still carry it. While it does, new sessions are refused and sessions that already exist aren't affected.

The agent accepts an update only when that update sends `tools` (`Tools` in C# and Go) without the offending name. The forwarder's next update should therefore include the tool list with the lookup renamed, for example to `antwerp_berth_status`, or removed.